**Q: Who is Claude Academy's "Move your organization to unified Claude" collection written for? I assumed it was end-user training that I could just send to all staff.**

Its audience is narrower than all staff. The collection is aimed at Enterprise Owners, admins and security teams. It takes those readers from their first read about unified Claude, the experience that brings chat and Cowork together, through to a full rollout.

The wider membership comes in at the fourth and last stage, "Roll out to everyone," when you tell people what changes and give them a first task. The three stages before it deal with understanding the change, reviewing security, and setting up a pilot.